A clinical operations manager reworded the main outcome of her study late in drafting. She wants to know which parts of the document feed the enrollment estimate, so that she can check them first.

Step 4 of the clinical-trial-protocol skill, found in Anthropic's anthropics/healthcare GitHub repository, draws on two protocol sections to prepare its sample size calculation. It tells Claude to read the primary endpoint description from Section 3 (Objectives and Endpoints) of `waypoints/02_protocol_draft.md` and classify its type. It then tells Claude to take the study design from Section 4 (Study Design) and settle two questions. One is whether the study is a randomized controlled trial (RCT) or single-arm. The other is whether it aims at superiority, showing the intervention is better than control, or non-inferiority, showing it is not worse. Sections 3 and 4 are the two she should reread.